**Unions and implicit conversions in the Claude API's C# request types**

Many fields of a Claude API request accept more than one shape of value. Anthropic's C# SDK models such a field as a union, a type that holds exactly one of several alternatives. Implicit conversions let a developer assign some values without wrapping them by hand. Three unions and one enum wrapper show the pattern and its limits.

The system prompt is the simplest case. `System` is declared as `MessageCreateParamsSystem?`, whose alternatives are `string` and `List<TextBlockParam>`. The conversion starts from the concrete list class, so an array literal is not converted. The elements are plain `TextBlockParam` objects; a type named `SystemTextBlockParam` does not exist.

```csharp
System = new List<TextBlockParam> {
    new() { Text = "You answer questions about train timetables." },
},
```

Documents use a wider union. A `DocumentBlockParam`, the content block for PDF and document input, has a source of type `DocumentBlockParamSource` with five alternatives: `Base64PdfSource`, `UrlPdfSource`, `PlainTextSource`, `ContentBlockSource` and `FileDocumentSource`.

Tool lists show that two properties with the same name can rest on different unions. `MessageCreateParams.Tools` is built on `ToolUnion`, whereas `MessageCountTokensParams.Tools`, used when counting a request's input tokens, is built on `MessageCountTokensTool`. The compiler reports the mismatch when it matters.

An enum wrapper works through the same language feature. The effort setting has the type `ApiEnum<string, Effort>`, which converts implicitly from `Effort`, so the member is written directly. The setting belongs inside `OutputConfig` and is not found at the top level of the request:

```csharp
OutputConfig = new OutputConfig { Effort = Effort.Low },
```